A product designer reviewing an onboarding flow for bakery owners asks why it should pause for a demonstration when it could collect answers and finish sooner. The gotchas file of the smb-onboard skill, part of Anthropic's Small Business plugin, gives the reasoning. The prove-value step, in which Claude runs something real on a tool the owner just connected, makes the owner trust that the setup is worth completing. It is also what distinguishes the skill from a form-filling exercise.

The file shows the mistake in one line: "Great, QuickBooks is connected! Now let me ask you a few questions about your business." If Claude moves straight from connection to interview like this, the "aha" moment never lands, and the owner leaves not knowing what they just enabled. The fix is to run the demo first.